`DIR/r3_verify.md` is the verify query that the judge sub-agent writes under the SELECT BRIEF of `/math-proof:siege`, a skill in the math-proof Claude Code plugin. DIR is the run directory. The brief calls for exactly one such file. It must contain the complete current draft proof, copied in full from `DIR/proof.md` with the shell command `cat` rather than retyped by the judge.